# Questions and Answers: Push Delivery in MCP Events

Push is the mode of the MCP Events Extension (SEP-3415, created 2026-10-05, status Final) in which a long-lived `events/stream` request delivers events as notifications. The first four answers reflect the SEP's non-normative server SDK guidance.

**When does a server offer push?**
The SDK infers it. Push is available when the transport supports streaming, meaning Streamable HTTP or stdio, and it is listed in the `delivery` array of `events/list` unless the author explicitly disabled it.

**Does the upstream system need to push for this to work?**
No. The default is poll-driven push: for every push subscription the SDK keeps an internal loop that periodically calls the check function (the author's function for finding changes since a cursor) and writes events to the stream. This is the easiest route for wrapping poll-only APIs such as Gmail's history endpoint.

**How is the internal loop avoided?**
A server with a true push source, such as a webhook, WebSocket listener or change stream, calls `server.emit()`, as named in the Python examples. That gives real-time push and webhook delivery for the event type, and the SDK routes emitted events to active streams with matching subscriptions.

**What happens when the stream ends?**
All loops and listeners stop, since push state lasts only as long as the `events/stream` request.

**Who should detect a dead stream?**
SEP-3415 leaves open whether this job should move to the core MCP protocol. Distinguishing quiet from dead is a transport matter that also affects `subscriptions/listen` and other long-lived requests. If the core gained a keepalive with interval negotiation, the extension would rely on it for liveness and use `notifications/events/heartbeat` solely to advance the cursor during quiet periods, which requires far less frequent messages.